**Pauses and JSON fragments in a streamed tool call**

Diego streams Claude API responses into a travel-planning app. Ordinary text displays fine, but when Claude calls his flight lookup tool, fragments of JSON arrive with gaps between them, and he suspects a network fault.

A stream delivers content in deltas, which are incremental updates, and two kinds are involved here. Text deltas carry simple text updates. `tool_use` deltas carry partial JSON strings for the `input` field of the tool call. The evaluation in the Claude Cookbook's Retrieval Augmented Generation guide (July 2, 2024, Claude 3-era documentation) also records that there may be delays between streaming events for `tool_use` deltas, because the model emits one complete key-value pair at a time.

Such gaps can therefore be normal behavior. Diego can show text deltas as they come and accumulate the partial JSON strings to build the tool's `input`.